**Can I exchange the auth code first and check the issuer afterward? (MCP client, OAuth over HTTP)**

No. The order is fixed by the Model Context Protocol authorization specification, version 2026-07-28. When the authorization response arrives at your callback, the client MUST apply the validation from RFC 9207 Section 2.4 before it transmits the authorization code to any token endpoint. That validation concerns `iss`, the response parameter identifying the issuer, and the issuer your client recorded from the authorization server's validated metadata before the redirect. In sequence, the browser delivers the callback with the code, the client validates `iss`, and only then does it send the token request with the `code_verifier` and `resource` values.